**Matching a Java catch clause to the failures you care about**

Start from what can go wrong in a Java call to the Claude API. If only an error event inside a stream concerns you, catch `SseException`. If anything the API reports concerns you, whether an error response or a stream error event, catch `AnthropicServiceException`. Transport trouble (a failed connection, a client timeout, a mid-stream drop) arrives as `AnthropicIoException`, outside the reach of those two. To take API-reported errors and transport trouble together, catch `AnthropicException`. All four classes are in `com.anthropic.errors`.